**Q: I've used plenty of mockup tools. What does the mockup block in html-plan actually take, and which knobs does it have?**

The html-plan plugin's `doc-mock` element shows real HTML from a `<template>` inside a frame.

```html
<doc-mock frame="none" w="440"><template>
<div class="ui">
  <div class="ft"><span class="btn pri">Send</span></div>
</div></template>
</doc-mock>
```

The frame is chosen with `frame="none|browser|phone|desktop|terminal"`. `w` is the width you design at: the mock renders at that width in a shadow root and scales down to the column. `h` clips the height. `url` and `title` fill the chrome, `label` sits above and `caption` sits below. Style the markup inline or with a `<style>` in the template. Several mocks of one app share CSS through one page-level `<style data-mock-shared>…</style>`.